An ES256-signed ID token from a Claude sign-in (beta) passes an algorithm check only if the verifier expects ES256. Developers using OAuth 2.0 login in Spring Security whose app expects RS256 can fix this on their own side, without touching the Claude Console. The change is to configure a resolver whose return value, the expected algorithm, is ES256.